**Using your own registered OAuth client with a remote MCP server in Claude**

Some customers have already registered an OAuth client with a remote MCP server's developer and want Claude to connect as that client. They can do so when adding the server by URL: instead of Claude relying on Dynamic Client Registration (DCR) or on Anthropic's hosted Client ID Metadata Document (CIMD), the customer supplies the registered value. The place to enter it is the custom connector dialog, and the value is the OAuth client ID.